A chess-coaching site wants Claude to remember each student's favorite openings between lessons. The developer expects the notes to be hosted for him, kept separate for each student automatically.

The Claude API memory tool provides the recall, but it is a client-side tool: the developer controls storage through their own implementation. Claude asks for operations on files in a `/memories` directory, and the site's tool handlers (the code that carries out those operations) decide where the data lives.

Separation between students is also the site's job. The reference implementations have no built-in access control, so a multi-user system must implement per-user memory directories and authentication in its tool handlers. Here, each handler should confirm which student is logged in and touch only that student's directory. API keys, passwords, tokens and other secrets must never be written to memory files.